**Finding out how long a task or roadmap will take**

To plan around a single task or an entire roadmap, ask Claude Opus 5.6 directly how long the work will take. No special prompt setup is required for such a time estimate. Two limits apply to the answer. It is approximate, and it is usually based on Claude Opus 5.6 doing the work, so a roadmap that a human team will execute needs a prompt that says people are doing it.